# Decision Guide: AWS Credentials for Claude Code on Amazon Bedrock

When you configure Claude Code for Amazon Bedrock manually, it finds credentials through the default AWS SDK credential chain. These questions lead to a method for supplying them.

**Does the machine already feed that chain?** An Amazon EC2 instance profile and Amazon ECS task credentials are examples. If so, skip the credential step and continue with the rest of the setup.

**Do you access your AWS account through IAM Identity Center?** Use an SSO profile. You sign in through IAM Identity Center in your browser and receive temporary credentials.

**Do you access it as the root user, as an IAM user, or through federation with IAM?** AWS recommends signing in through the browser with your AWS Management Console credentials. This method also yields temporary credentials.

**Do you want a credential limited to Amazon Bedrock?** Use an Amazon Bedrock API key. It is a bearer token that Claude Code presents instead of AWS credentials, and it works only for Amazon Bedrock.

**Are you working with an access key?** Two methods accept one, and they differ in where the key lives:

| Method | What it holds | Where it is kept |
|---|---|---|
| `aws configure` | An IAM user's access key | A profile in your `~/.aws` directory |
| Access key environment variables | An access key, or temporary credentials with a session token | The current shell only |

One caution applies here: AWS warns against using an IAM user's access keys when you develop purpose-built software or work with real data.